Which DNS zone needs the TXT record before you submit an OAuth app for review in the Claude Console? Look at the homepage that you set for the app. Its hostname, minus any `www.` at the front, is the single domain you have to prove; a homepage of `https://www.example.com` means proving `example.com`. Sign in with Claude, currently a beta service, calls this value your app's domain. Redirect URIs add no further domains to prove at publication time.